**Q: We use workload authorization grants with self-hosted Claude Managed Agents. When the agent identity signing key changes, is it only the MCP gateways I need to coordinate with?**

The list is longer than that. Receivers are the parties that need your published public keys, and with workload authorization grants two more kinds count: each authorization server, and the client registration for each `client_id` setting. Both are treated as receivers in a planned key change and in a leak. In a planned change, for instance, your servers wait to sign with the new key until these have it as well. Whenever you publish a key set, send it to the administrator of every authorization server.